Calculations go to a dedicated calculator agent, product dimensions go to a product master data agent, and geography queries go to a geography master data agent. That division of labor belongs to L'Oréal's conversational analytics system, where Claude does the routing when an employee asks a data question in natural language. Semantic API agents and data retrieval systems are also among the components Claude coordinates with. L'Oréal chose to build these function-specific agents instead of depending on one model for every task.